**Q: Quick check on Claude API federation: will the rule's `audience` pass if it's just the first part of the token's `aud` value?**

No, a partial value fails. During a Workload Identity Federation (WIF) exchange, in which a JWT from your identity provider is traded for an Anthropic access token, the JWT's `aud` claim must contain the federation rule's `audience` value as an exact match. For a single string, the two values must be identical. For an array, one element must match exactly, and the other elements can be different audiences. A token that fails this check gets the generic `401` `authentication_error` with `Authentication failed`, so decode the JWT and compare `aud` with the rule's `audience` directly.